**Does the Coinbase plugin for Claude let it see my balances, or is it only prices?**

It covers more than prices. The Coinbase plugin, listed in the Claude marketplace on claude.com, is described as "Read-only Coinbase MCP access to market data, authorized balances and holdings, and order history." That gives three kinds of information: market data, the balances and holdings that have been authorized, and the history of orders. Two qualifiers in that description matter. The access through the Coinbase MCP is read-only, and the balances and holdings are limited to authorized ones.